**A `BetaAPIKey` object as the result of a revocation**

A developer who permanently disables a Claude API key gets a description of an API key back in the success response, and that object's type is `BetaAPIKey`. The call that produces it is listed under the beta organization part of the Claude API reference. It is named Revoke API Key, and its route is `POST /v1/organizations/api_keys/{api_key_id}/revoke`. Turning a key off this way is irreversible.